The `anthropic_beta_skill` data source of the Anthropic Terraform provider has six read-only attributes: `created_at`, `display_name`, `id`, `latest_version_id`, `source` and `updated_at`. Two of them are timestamps. `created_at` is an ISO 8601 string giving when the skill was created, and `updated_at` is an ISO 8601 string giving when it was last updated.

```terraform
variable "skill_id" {
  type = string
}

data "anthropic_beta_skill" "example" {
  skill_id = var.skill_id
}

output "created" {
  value = data.anthropic_beta_skill.example.created_at
}
```